`bedrock-runtime` is the Amazon Bedrock endpoint that serves the `InvokeModel` and `Converse` APIs, and using Claude that way is called Claude on Amazon Bedrock. Its counterpart is `bedrock-mantle`, home of Claude in Amazon Bedrock, where the Messages API is available at this path:

```
/anthropic/v1/messages
```

The style of API that an application uses decides which of the two endpoints it calls.